**Glossary: terms for API keys in the Claude Admin API**

These entries cover the fields and actions that an administrator meets when monitoring API keys through the Claude Admin API. Three of the fields, `expires_at`, `principal` and `scope`, are present on every key in a response.

**`expires_at`.** The time at which the key expires. A key created without an expiration has `null` here, so `null` reads as "has no expiration".

**`principal`.** The identity that the key acts as. Its value reveals the key type, as the next three entries show.

**Personal key.** A key that acts as a user. Its principal is `{"type": "user_actor", "user_id": "user_..."}`.

**Service account key.** A key that acts as a service account, which is a non-human identity. Its principal is `{"type": "service_account_actor", "service_account_id": "svac_..."}`.

**Workspace key.** A key whose `principal` is `null`.

**`scope`.** Where the key can work, which is a separate question from whom it acts as. It takes one of two shapes.

**Workspace scope.** `{"type": "workspace", "workspace_id": "wrkspc_..."}`. The key is limited to the single workspace named in the object.

**Organization scope.** `{"type": "organization"}`. The key can work in several workspaces.

**Deactivation.** Setting a key's status to `inactive`. The Python SDK does this with `client.organization.api_keys.update`, which takes the key's `apikey_...` ID as its first argument.

**Renaming.** Passing `name` to that same update method. One call can rename and deactivate together:

```python
import anthropic

client = anthropic.Anthropic()

api_key = client.organization.api_keys.update(
    "apikey_01Rj2N8SVvo6BePZj99NhmiT", status="inactive", name="New Key Name"
)

print(f"id: {api_key.id}")
print(f"name: {api_key.name}")
print(f"status: {api_key.status}")
```

The returned object reports the key's `id`, `name` and `status`.